**What can CoDesign output? I need files for a print shop, and maybe something for motion too.**

Both are covered by what the CoDesign plugin's Claude marketplace listing claims. It says the plugin exports print PDFs and names two print features for them in parentheses: CMYK and bleed. Videos are the second export type that it names. For a print job, then, the relevant output is the PDF with CMYK color and bleed, and for motion work it is the video export.